Out of habit, Mei opens two terminal windows whenever a project has both a server and a web interface, one for each. She does the same for the chat example in the anthropics/claude-agent-sdk-demos repository and then goes looking for two separate start commands.

The second window is unnecessary. The Simple Chat App, a demo built on the Claude Agent SDK, starts both halves with one command. Mei first installs the dependencies and then runs the development script:

```bash
npm install
npm run dev
```

`npm run dev` launches the backend (Express + WebSocket) on http://localhost:3001 and the frontend (Vite + React) on http://localhost:5173. She then opens http://localhost:5173 in her browser. These steps assume the prerequisites are met: Node.js 18+ and Claude Agent SDK credentials, given through the `ANTHROPIC_API_KEY` environment variable.